# Troubleshooting: A Claude Code Plugin Is Enabled in Settings but Isn't Working

**Symptom.** A settings file lists a plugin under `enabledPlugins`, yet the Claude Code session behaves as if the plugin were absent.

**Background.** An `enabledPlugins` entry is only the first of three steps. Settings declare the plugin, Claude Code fetches it into `~/.claude/plugins/`, and the session loads it. Find the step where it stopped.

**Check 1: Did the change happen after the session loaded its plugins?** A session works from the plugins it loaded when it started or when it last reloaded. If you enabled, disabled, installed, or updated the plugin outside the `/plugin` panel, run this in the session:

```
/reload-plugins
```

Starting a new session has the same purpose.

**Check 2: Was the plugin on disk at startup?** Claude Code makes no network requests to load plugins when a session begins. It reads `installed_plugins.json` and the cache. The declared marketplaces, which are the catalogs that plugins come from, are checked in the background only once the session is running.

**Check 3: Is the marketplace new to this user?** `known_marketplaces.json` lists the marketplaces that Claude Code has fetched. When settings declare one that this file doesn't contain, the background check clones it, and Claude Code can then download enabled plugins that are missing from the cache. In an interactive session, a plugin reload follows.

**Check 4: What does the Errors tab say?** Open `/plugin` and look at **Errors**. The message `Plugin "<name>" not cached at <path>` has its own fix in Claude Code's plugin troubleshooting guidance.